An accounting firm that uses an invoicing product wants its bookkeeping agent to approve payments while its other agents only read. The product's developer first considers issuing a separate password for each agent.

Workload authorization grants for Claude Managed Agents (beta, available by request) already say who is calling. The grant is a short-lived JWT that Anthropic sends to the product's OAuth token endpoint. Anthropic sets its `agent_id` claim to the ID of the agent that makes the call, for example `agent_011CYm1BLqPXpQRk5khsSXrs`, and the authorization server can narrow access by that value.

One exception affects the policy: for an inline agent or an outcome evaluation, `agent_id` is the ID of the session's agent. A server that checks only the issuer lets every agent in the customer's organization get access.